**`x-claude-code-context-compacted`**

`x-claude-code-context-compacted` is a Claude Code gateway hint header that shows up exactly once per compaction, on the first main-conversation request that follows it. It uses the same trigger values as `x-claude-code-compaction`: `auto`, `manual`, or `reactive`. Its presence means the conversation prefix from before this request is no longer in use, so a gateway can drop a cache keyed on it. As with all hint headers, it requires v2.1.273 or later, and `CLAUDE_CODE_GATEWAY_HINT_HEADERS=1` anywhere but a direct Anthropic API connection.